**The Ruby call that starts a Claude Managed Agents session takes an `environment_id`. Where does that value come from, and what does it look like?**

It is the `id` of an environment, and it has the form `env_...`. From Ruby code, you get one by calling `client.beta.environments.create` with a `name` and a `config` hash:

```ruby
environment = client.beta.environments.create(
  name: "my-dev-env",
  config: {
    type: "cloud",
    networking: {type: "limited", allow_package_managers: true, allow_mcp_servers: true}
  }
)
puts "Environment ID: #{environment.id}" # env_...
```

Here `config` selects a cloud environment and holds its network settings. Pass `environment.id` as `environment_id:` to `client.beta.sessions.create`. Creating environments in code is for programmatic provisioning; otherwise, the recommended way is to keep the definition in a version-controlled file and sync it with `ant apply`.